**I switched Cowork off for our Enterprise org, so Claude can't run code or touch files anymore, correct?**

Not necessarily. Turning Claude Cowork off on Claude Enterprise leaves the unified Claude experience, which brings Chat and Cowork together, untouched, because it has its own switch named `Chat and Cowork unified`. With Cowork off, Claude can still run code and work with files from a chat when all three of these settings are on:

- `Chat and Cowork unified`
- `Chat`
- `Cloud code execution and file creation`

If your goal was to stop code execution and file work, review those three settings, since the Cowork switch alone doesn't govern them.